**Walkthrough: How Resolve Supports a Storm Response**

Resolve is the flagship product of IFS Nexus Black: an AI assistant built on Claude that accompanies engineers on transmission poles, in engine rooms and in the field. It is also the first major product of the company's work with Anthropic. Anthropic's customer story on IFS Nexus Black describes how Resolve is used when a storm threatens utilities.

1. **Assess the weather.** Resolve assesses when storms could intensify.
2. **Locate the risk.** It identifies the areas that face the highest risk of disruption.
3. **Send technicians.** Utility technicians are then directed to the highest-priority sites.
4. **Coordinate crews.** Teams across different utilities are coordinated for a faster response.
5. **Advise on-site.** Working from image or video capture, Resolve advises the engineer on repairs.
6. **Move the parts.** Essential parts are redirected automatically.

Behind this kind of coordination is the team's work with Anthropic's Agent SDK. IFS Nexus Black used it to develop agentic capabilities that can link multiple field service workflows, beginning with initial diagnostics and continuing through parts ordering to final verification. Disaster recovery is one possible use case for them, and the factory floor is another.

The setting matters because, as the story puts the case, industrial AI must work in real operating environments. Gloved engineers can't type into a chatbot, offshore wind farms need systems that run without signal, and manufacturing plants depend on 40-year-old machinery that any solution has to work with. One mistake in such places can prolong a power outage, halt a production line or cost millions in wasted inventory.